It is Friday afternoon at an architecture firm, and Samuel, the IT administrator, has one person to take out of one group. Writing a program for a single change seems excessive, so he opens a terminal.

A single curl command against the Claude API's Remove RBAC Group Member endpoint handles it. Samuel sets `RBAC_GROUP_ID` to the ID of the RBAC Group, `USER_ID` to the ID of the User and `ANTHROPIC_API_KEY` to his API key, then runs:

```bash
curl https://api.anthropic.com/v1/organizations/rbac_groups/$RBAC_GROUP_ID/members/$USER_ID \
    -X DELETE \
    -H 'anthropic-version: 2026-10-21' \
    -H "Authorization: Bearer $ANTHROPIC_API_KEY"
```

`-X DELETE` sets the method, and the key travels as a Bearer token in the `Authorization` header. The call works for Claude Enterprise organizations only, and it cannot change a group provisioned by an identity provider (source type `"scim"`).